Hana, a backend developer at a recruiting agency, is puzzled. Zoom answered her request to add a recruiter with a success code, yet the recruiter's account is not ready for scheduling.

The Zoom plugin's "User and Meeting Creation Chain" guide lists this case as "201 but pending". The creation request can return 201 while the user is still pending, because the user needs to activate. With the `create` action, for instance, activation happens when the user clicks a link in an email.

The guide offers two solutions. One is the `autoCreate` action, which creates a pre-activated user. The other is to wait for activation before creating the meeting:

```javascript
if (user.status !== 'active') {
  console.log('Waiting for user activation...');
  await waitForUserActivation(user.id, accessToken);
}
```

By default, the guide's `waitForUserActivation` polls every 5 seconds for up to 5 minutes.